**A Claude Enterprise custom role can't loosen a connector tool past the organization's limit**

Granting "Always allow" in a custom role doesn't guarantee that a member set to "Custom" gets it. Roles on Claude Enterprise plans can narrow access to a connector's tools but never widen it beyond what the organization permits. When the organization has a tool at "Always ask," the member ends up at "Always ask" whatever more generous grant their roles carry, and "Blocked" at either level shuts the tool off. The limit responsible is the organization-wide tool policy, configured per connector and per tool under Organization settings > Connectors.